A tutoring app on the Claude API sends a request, then waits while a student works on an answer. If those waits outlast the default prompt cache, paying 2x for writes instead of 1.25x can be worthwhile, but only to the extent that misses are avoided. Students who return after more than an hour make that premium a net loss against the default. Much shorter pauses may be served better by a keep-alive request with `max_tokens: 0`, especially where the model's cache reads are cheapest. The 2x option is the 1-hour cache duration.